Get effective organization settings is an endpoint of Anthropic's Compliance API that reports on one linked organization under your parent organization at a time. Its path is `GET /v1/compliance/organizations/{org_uuid}/settings`. The word "effective" means the settings actually in force: the values left once regulatory restrictions (such as HIPAA), feature-availability rules, organization-type defaults, and inter-feature dependencies have been applied. Because those four influences act on top of an administrator's choices, a returned value can differ from the one the administrator configured.